Asked to write background notes for an AI assistant, a hardware maker named Yuki opens a chat right away and then stalls. She hasn't yet worked out what to say about her plant-watering gadget or her own part in it.

The builder brief exercise in Claude Academy's "AI Fluency for builders" course starts away from the chat. A builder brief is a reusable context document given to AI at the start of any project, and Part I of the exercise is written self-reflection done before opening any AI tool. Yuki writes what she is building or planning to build, naming the product, the users and the problem it solves. She records her role and what she is personally responsible for shipping. She notes where she already uses AI, where she has avoided it, and why. A sentence-completion prompt rounds out the four questions.